**Q: Which Zoom webinar token endpoints exist, and what is each for?**

The Zoom Meetings API has four, all GET, as listed in the Zoom plugin's reference in Anthropic's knowledge-work-plugins repository:

```
GET /webinars/{webinarId}/jointoken/live_streaming
GET /webinars/{webinarId}/jointoken/local_archiving
GET /webinars/{webinarId}/jointoken/local_recording
GET /webinars/{webinarId}/token
```

Three share the `/jointoken/` prefix. The `live_streaming` endpoint returns a join token for live streaming, and `local_recording` returns a join token for local recording. The `local_archiving` endpoint returns an archive token for local archiving, even though its path contains `jointoken`. The fourth endpoint stands apart from that prefix: `/webinars/{webinarId}/token`, with the operation ID `webinarToken`, gets the webinar's token.